**Making skills installable from a marketplace**

For other people to discover a set of skills in a marketplace and install them into Claude Code, the skills are packaged in a plugin, and the plugin is then distributed to that marketplace. Packaging means giving every skill a folder of its own with a `SKILL.md` file inside, much as skills are arranged under `.claude`. Those folders go into a directory created in the plugin project and named `skills`.